A farmers' market vendor notices something odd while checking her month. Most of her Square money reaches the bank the business day after she sells, but some deposits carry the same date as the sales themselves. She wonders whether one set of dates is wrong.

Both patterns can be correct. The settlements reference in the month-end-prep skill, from Anthropic's Small Business plugin, says Square's default is next-business-day arrival. A user who has Square Instant Transfer, however, may see funds arrive on the transaction date. The date that counts for reconciliation is the payout's `arrived_at` field, which records when the funds landed in the bank account. If the vendor has Instant Transfer, same-day deposits are expected, and matching each payout by `arrived_at` against QuickBooks handles both kinds.